The Sales plugin for Claude includes skills that activate automatically when they are relevant. Account research supplies company intel and key contacts. Call prep offers suggested agendas and discovery questions. Daily briefings come with pipeline alerts. Outreach drafting takes a research-first approach. Competitive intelligence produces differentiation matrices and sales talk tracks. These five skills are listed in the plugin's entry in the Claude marketplace.